# How to send a first Claude message from Python or TypeScript

Anthropic publishes client SDKs, which are libraries for calling the Claude API, with streaming, retries and error handling built in. They cover Python, TypeScript, C#, Go, Java, PHP and Ruby, and a Rust SDK is in beta. These steps use the first two to call the Messages API.

**1. Install the package.** Python's is named `anthropic`, and TypeScript's is `@anthropic-ai/sdk`.

```bash
pip install anthropic
```

```bash
npm install @anthropic-ai/sdk
```

**2. Pick a model.** When unsure, start with Claude Opus 5.6, which is recommended for most workloads. Its ID is `claude-opus-5-6`.

**3. Create a client and send a message.** In Python, import the module and construct `anthropic.Anthropic()`:

```python
import anthropic

client = anthropic.Anthropic()
message = client.messages.create(
    model="claude-opus-5-6",
    max_tokens=1024,
    messages=[{"role": "user", "content": "Hello, Claude"}],
)
print(message.content)
```

In TypeScript, `Anthropic` is a default import, and the call is awaited:

```typescript
import Anthropic from "@anthropic-ai/sdk";

const client = new Anthropic();
const message = await client.messages.create({
  model: "claude-opus-5-6",
  max_tokens: 1024,
  messages: [{ role: "user", content: "Hello, Claude" }]
});
console.log(message.content);
```

**4. Read the reply.** Both versions find Claude's answer in `message.content`.

The two calls share their vocabulary. Each uses `client.messages.create`, each passes the model ID as a string, and each spells the token parameter `max_tokens` with an underscore, TypeScript included. Python supplies the values as keyword arguments, while TypeScript wraps them in one object.